**Where do I find instructions for taking back the Reader role we gave Anthropic on our Azure subscription, and will doing that break the link?**

Open the account's page in Anthropic's Verification Portal and follow the steps under **How to revoke**. You're free to remove the verification access whenever you like, and the subscription remains linked afterward. The same is true on the other clouds, where the access is the `AnthropicVerification` role on AWS or read-only access to the project's basic details and IAM policy on Google Cloud. Those two clouds have one consequence to plan for: with the access removed, you can't refresh a linked AWS account or Google Cloud project until you grant it again.